A travel-booking agent offered a customer three hotels, and she ignored all of them and typed, "Actually, I'm staying with my sister." The developer reviewing the transcript needs to know where such a reply ends up.

In the Claude Agent SDK for Python, questions of this kind come from the built-in `AskUserQuestion` tool. Its output has a `response` field that holds a freeform reply the user typed instead of answering the questions. When `response` is set, Claude receives "The user responded: ..." in place of the answer list. Code that reads `UserMessage.tool_use_result` should check `response` first and fall back to `answers`, the map from question text to answer string.

```python
if result.get("response"):
    print("Freeform reply:", result["response"])
else:
    print(result["answers"])
```